Augment Code, a maker of AI-powered software development tools that uses Claude on Google Cloud, is the subject of an Anthropic case study reporting a large cut in one project's timeline. According to the case study, an enterprise customer of Augment finished a project in two weeks. That customer's CTO had initially estimated the work would take 4-8 months. The figure describes one customer's project.